Tomás maintains scripts for a school cafeteria. He has label scans saved on his laptop and first tried putting the file path into his message to Claude, which sent only text.

To send a local image to the Claude API from Python, the Claude Cookbook's vision-with-tools recipe (model `claude-opus-5-5`) converts the file to base64, a text encoding of binary data. It opens the file in binary mode with `"rb"`, encodes the bytes with `base64.b64encode`, and turns the result into a string with `.decode("utf-8")`.

```python
import base64

def get_base64_encoded_image(image_path):
    with open(image_path, "rb") as image_file:
        binary_data = image_file.read()
        base_64_encoded_data = base64.b64encode(binary_data)
        base64_string = base_64_encoded_data.decode("utf-8")
        return base64_string
```

The returned string becomes the `data` value inside the `source` of an image content block in Tomás's user message.